Reviewing an old ticket classifier, a new developer at a help desk company notices that it sends one message to Claude, receives one answer, and handles everything else in the company's own code. He wonders whether the original author missed a feature.

The design matches how the Claude API began. When Anthropic opened Claude to developers in 2023, the API was deliberately simple: "tokens in, tokens out." The developer sent a prompt, Claude returned a completion, and the developer built the harness and underlying infrastructure. The API grew steadily richer over the years, but Anthropic's Applied AI team notes that the contract underneath never changed: one request, one model turn, and the application decides what happens next. For a long time that was enough for single-turn work such as summarizing a document, classifying a support ticket or rewriting text.